**Q: Is a redeemed fallback credit always worth exactly the number of cached tokens my refused request read? I've been treating it as a fixed amount.**

Treat that number as a ceiling. Fallback credit (beta on Claude Platform, `fallback-credit-2026-07-01`) reprices cached tokens from write to read rates when you retry a refused request on another model. The credited amount can't go above what the refused request read from its cache, and it is measured on the prompt using the fallback model's own count, so it need not equal your original figure.

It can even be zero while the token counts as redeemed. One such case is a fallback model whose cache already contains the prompt.